**Q: I figured the diagrams from tres-tx-story always print the token's full symbol. Is that so?**

Only for short symbols. In diagram labels made by `tres-tx-story`, a skill in the TRES Finance plugin for Claude Code, a symbol of 6 characters or fewer, such as ETH, USDC, DAI or CRV, is used as-is. A symbol of 7–10 characters stays as-is only if the full label, meaning the amount plus the symbol, fits the available space. Three kinds of symbol are replaced with `"LP tokens"`: those longer than 10 characters, those containing `+`, and those naming a compound LP token.